**One session in order: a report on sends, from first query to saved segment**

This timeline follows the instructions in the manager-report skill of the partner-built Common Room plugin (anthropics/knowledge-work-plugins), for a sales manager asking about the team's sends.

**First, destinations are identified.** One contact often goes to several places in a workflow, such as an Outreach sequence and a Salesforce export. Claude is told to fetch the names once from `commonroom_query_analytics`, querying `actions` by `["sepDestination"]` with `repMetrics: ["recordsAddedToSep"]`. Names like `addTo…Sequence` mark sequences, and `exportTo…` and `create…Prospect` create CRM records.

**If a query fails with a 400,** the message names the allowed combination, and the skill allows one corrected retry.

**Next, results are interpreted.** An absent rep, week or segment row stands for 0. Sub-teams get separate `team` rows because each row is the rep's own team, and they are rolled up if the manager thinks of one team.

**Then the report is written.** It begins with a single actionable sentence, followed by the table, and gives the window, time zone and teams. It explains what a metric counts when that matters and offers a chart for trends, as a chart or doc artifact where the client supports one. Pipeline and meeting questions pass to the roi-attribution skill, since activity isn't an outcome.

**Finally, a list may be saved.** If a drill-down into individual actions yields a list worth acting on, Claude offers a segment and asks before creating it. It collects every `recordId` by paging with the cursor, separating contacts from organizations because a segment holds one record type. `commonroom_create_segment` is called without a filter, with `entityType` `contact` or `organization` and a name based on the report and window. `commonroom_update_object` then adds up to 100 records per call.